A startup's operations lead has been asked to check a draft record of the last board meeting. She has never read one and doesn't know which parts should appear, or in what sequence.

The board-minutes skill in the corporate-legal plugin of Anthropic's claude-for-legal repository sets out a standard structure, which Claude is to adapt to the company's house format. It runs in this order:

1. A header block with the meeting type or committee, company name, date and location.
2. The opening.
3. Attendees.
4. Approval of the previous minutes.
5. One section per agenda item.
6. Adjournment, stating the time and that there was no further business.
7. The signature block.

The signature block carries a signature line for the secretary. Some formats add a countersignature by the chair, so her company's own format decides whether a second line belongs there.